**`description` and `instructions` on S3 resources**

`description` and `instructions` are optional string fields on `s3_mount` (S3 folder) and `s3_object` (S3 file) resources in Claude Managed Agents on Amazon Bedrock (beta API). `description` says what the folder or file holds, in up to 1024 characters. `instructions` says how the agent should use it, in up to 4096 characters. Both are given to the model as context.

```json
{
  "type": "s3_mount",
  "mount_as": "read_only",
  "mount_path": "/mnt/styles",
  "region": "us-east-1",
  "s3_uri": "s3://my-bucket/styles/",
  "description": "Style guides for product copy",
  "instructions": "Read the matching guide before drafting any text."
}
```